The path `/workspace` plays two roles in Claude Managed Agents (beta). Anthropic's cloud sandboxes keep skills and repositories there, and the sample code for self-hosted sandboxes uses it as the working directory. It is not, however, what a self-hosted worker picks on its own. Unless you set `--workdir` on the `ant` CLI or `workdir` (Go: `Workdir`) in an SDK, the worker operates in the current directory. Whenever the working directory is something other than `/workspace`, update the agent's system prompt so that Claude can find the skill files.